An integration developer is mapping a plant's warehouse and shipping statuses onto a defect record, and he needs to know which places a bad part can be recorded as being in.

The nonconformance report (NCR) contract in the claude-for-manufacturing plugin answers with a fixed enum. Its `containment` list says where suspect parts physically are, and each entry has a required `location` field that takes one of five values:

- `wip_at_machine`
- `finished_goods`
- `in_transit`
- `at_customer`
- `installed_at_customer`

The contract treats these as five different places calling for five different actions and five different urgencies. Parts received by a customer and parts already installed at a customer are separate values. His mapping has to land every status on one of these five names, and each NCR that `ncr-writeup` emits for `root-cause-capa` addresses all five.